The agent behind a board-game publisher's rulebook pipeline reads chapters freely, runs shell commands that the lead designer wants to inspect, and posts to Slack. The developer needs approvals in some places and none in others.

Claude Managed Agents handles this with permission policies, and the recommended layout has three parts. First, the prebuilt toolset's `default_config` uses `auto`, where the server runs calls it judges safe, denies high-risk ones and pauses any it cannot judge:

```yaml
type: agent_toolset_20260401
default_config:
  permission_policy: {type: auto}
configs:
  - {name: web_fetch, enabled: false}
  - {name: web_search, enabled: false}
```

Second, a tool whose calls a person must review before they run, `bash` in this case, gets `always_ask`. Third, the `mcp_toolset` that carries the Slack connection is left alone, since its default is already `always_ask`.